Zero data retention makes a local session, meaning one that runs on a user's machine, unreadable through the Claude Compliance API. While it is in effect for a session, `GET /v1/compliance/apps/sessions/local/{session_id}` and `GET /v1/compliance/apps/sessions/local/{session_id}/messages` both respond with a 404 `not_found_error`:

```text
Local session not found.
```

A session that never existed produces this exact text too, so the response alone does not show that zero data retention was the reason.